Some non-disclosure agreements stray from a team's playbook in ways that fall short of a categorical deal-breaker, and others include a term on which the playbook is silent. Either case calls for a decision from the approver, which is why Claude lists every such item separately. The triage label for these agreements is YELLOW, one of three results (alongside GREEN and RED) defined by nda-review, the NDA triage skill in the commercial-legal plugin of Anthropic's claude-for-legal GitHub repository.